**Auditing session-start code after requiring approval**

Two things in a request that starts a session can bypass a recent approval change: an older agent version, or an override of the agent's tools. Either one means the new session isn't reached by the update to the agent. Developers using Claude Managed Agents on Amazon Bedrock, where it is a beta, should therefore check how their sessions are started whenever they switch an agent's permission policy to `always_ask`.